Most new Claude API features and betas reach customers on Claude Platform on AWS with no separate integration step in between, because Anthropic runs that platform as well as the first-party API. The feature sets match except for a listed set of limitations. Opting in to a beta works the same way in both places: the request carries the `anthropic-beta` header.